**Q: I grouped connector usage by RBAC group, added up the rows, and got more than the organization total. Surely each user lands in exactly one group?**

That assumption doesn't hold here. With `group_by[]=rbac_group_id` on the Claude API's `GET /v1/organizations/analytics/connectors` endpoint, a user is attributed to every group they held at any point during each covered UTC day.

```
GET /v1/organizations/analytics/connectors?date=2026-06-01&group_by[]=rbac_group_id
```

A person who held two groups that day, whether at once or one after the other, is counted under both. The grouped rows are therefore not an exclusive partition, and they can sum above org-level totals. For the organization-wide figure, use an ungrouped request instead of adding group rows. The endpoint requires a Claude Enterprise plan and an API key with the `read:analytics` scope.